Claude Cowork, the Claude desktop app mode for handing Claude whole pieces of work, does not replace Chat. Chat stays the place to think through problems, draft and refine, brainstorm, ask questions and use Claude as a sounding board. What Cowork adds is delegation, while each of those conversational uses continues to belong to Chat.